An accounting tool has Claude reconcile invoices in a desktop spreadsheet program, but the prototype halts after the first screenshot and waits for someone to type "continue". What it lacks is the agent loop, the cycle that drives the computer use tool (`computer_toolset_20260801`) on the Claude API without further user input.

In each round, Claude returns tool use requests, the application runs them on its desktop environment, and it calls the Messages API again with the results in a new `user` message. Claude studies those results to decide whether more work remains. If so, the next response again has a `stop_reason` of `tool_use`, and the application repeats the round. Once the task is complete, Claude returns a text response for the user. The prototype can drop its manual prompt and keep looping for as long as `stop_reason` is `tool_use`.